**Q: I've already generated context for every chunk for my embeddings. Is that text good for anything else, or is it single-purpose?**

You can reuse it with BM25 search. The Claude Cookbook guide "Enhancing RAG with contextual retrieval" calls this technique Contextual BM25. It takes the same chunk-specific context that was produced for Contextual Embeddings (the method of adding relevant context to each chunk before embedding) and applies it to BM25 search.

Contextual BM25 is used as a hybrid search, and its purpose is to improve retrieval performance further in a Retrieval Augmented Generation (RAG) system built for Claude. In the guide's Python code, the `elasticsearch` library provides the BM25 search.